**As the platform engineer, can I put all the Claude API federation settings in the EKS Pod spec so application developers never touch credentials code?**

You can. The Anthropic SDK reads the Workload Identity Federation environment variables automatically. Set these five in the Pod spec:

- `ANTHROPIC_IDENTITY_TOKEN_FILE` (the projected token's path, such as `/var/run/secrets/anthropic.com/token`)
- `ANTHROPIC_FEDERATION_RULE_ID`
- `ANTHROPIC_ORGANIZATION_ID`
- `ANTHROPIC_SERVICE_ACCOUNT_ID`
- `ANTHROPIC_WORKSPACE_ID`

With those in place, developers construct the client with no arguments. In Python:

```python
import anthropic

client = anthropic.Anthropic()
```

There is no need for them to build a `WorkloadIdentityCredentials` object. The token file should be the dedicated projection with audience `https://api.anthropic.com`, and the cluster's federation issuer and rule must already be registered with Anthropic.